The `system` parameter, given as a list of text blocks in the Anthropic Python SDK, can carry a `cache_control` breakpoint that keeps the system prompt cached across threshold compactions. Threshold compaction is a Claude Messages API beta that summarizes older context automatically; `betas` and the `compact_20260112` edit turn it on.

```python
client = anthropic.Anthropic()
messages = [{"role": "user", "content": "Help me build a website"}]
response = client.beta.messages.create(
    betas=["compact-2026-01-12"],
    model="claude-opus-5-6",
    max_tokens=16000,
    system=[
        {
            "type": "text",
            "text": "You are a helpful coding assistant...",
            "cache_control": {"type": "ephemeral"},
        }
    ],
    messages=messages,
    context_management={"edits": [{"type": "compact_20260112"}]},
)
```